**Worked example: a supervisor agent builds a marketing campaign**

Anthropic's guide "Building Effective AI Agents" illustrates a hierarchical multi-agent system with a hypothetical marketing agency. In this pattern, a supervisor agent analyzes incoming requests, routes them to role-specific specialists and synthesizes their responses. The subagents are treated as tools, and the supervisor uses a tool-calling model to decide which agent tools to invoke.

1. A client submits a brief with objectives, target audience, budget constraints, timeline and brand guidelines.
2. The marketing director agent, acting as supervisor, creates an execution plan that maps tasks to specialists.
3. The market research agent analyzes the audience, the competitive landscape and market opportunities, then reports back.
4. The creative design agent develops visual concepts, with the supervisor reviewing and approving the direction.
5. The copywriting agent produces messaging strategy, ad copy and content across channels.
6. The media planning agent recommends media mix, channels, budget allocation and timing.
7. The marketing director synthesizes the outputs, resolves conflicts between specialist recommendations and prepares the integrated campaign proposal.
8. The client receives the final campaign strategy.

The example has one layer of specialists, but the pattern allows more. Subagents can have subagents of their own. Such a group is abstracted from the supervisor, which interacts only with the subagent team leader and remains unaware of further delegation.

Multi-agent systems consume significantly more tokens than single interactions. The guide argues that the performance gains justify that cost for high-value, complex tasks that require specialized knowledge or exceed single-agent context limits.